A developer who normally uses the `ant` CLI with an Anthropic sign-in needs different habits for OpenTelemetry destinations on Claude Models on Google Cloud (Anthropic managed). Authentication comes from Google Cloud, so `ant auth login` must not be run, and CLI credentials like `ANTHROPIC_API_KEY` or `--profile` should be cleared. If you choose cURL or another HTTP client instead, send the calls to the organization-level base URL, recognizable by its ending, `/claudeOrganization/invoke`.